**New to this. What should I set up before starting the "How to ship and scale agents with Claude Managed Agents" workshop?**

Three steps get you ready for this Anthropic workshop, where you build an agent live on your own laptop.

1. Clone the workshop repository, found at cwc26.short.gy/workshops.
2. Enter the session's repo with this command:

```
cd cwc-workshops/ship-your-first-managed-agent
```

3. Have your Anthropic API key ready.

With those steps finished, you can follow the hands-on build, which produces a working incident-investigator agent on Anthropic's Managed Agents platform. The webinar is available on demand.